A game studio already routes all of its model traffic through an in-house gateway and wants a new playtesting agent to follow the same path. The developer was about to write a custom agent loop just to control where the calls go.

Self-hosted Claude Managed Agents offers this as an optional feature, choice of inference provider, which the hosted service doesn't have. The server can send model calls to the Claude API, to a cloud provider, or to your own model gateway.

The studio picks the gateway and checks what changes with it. Features such as web tools and fast mode depend on the inference provider. With a model gateway, images sent by `url` reach the model only as a URL, and sessions should be created without async tools. Access to self-hosting is requested through the Anthropic account team.